# Four github.com habits that change on GitHub Enterprise Server

Claude Code works with GitHub Enterprise Server (GHES), GitHub's self-managed edition, on Team and Enterprise plans. Several shortcuts that developers learn on github.com do not carry over, and each has a replacement.

The first is the repository shorthand. When `/plugin marketplace add` receives a name in `owner/repo` form, it always looks on github.com. A plugin marketplace stored on GHES is therefore added by its complete git URL, preferably over HTTPS:

```bash
/plugin marketplace add https://github.example.com/platform/claude-plugins.git
```

Next comes the `/install-github-app` command, which is github.com only. For GHES, an Owner follows the admin setup flow on claude.ai, which connects the instance and creates a GitHub App on it. GitHub Actions is supported on GHES, but the workflow is set up by hand, by adapting `examples/claude.yml` from the `anthropics/claude-code-action` repository.

The GitHub MCP server is the third case, since it does not work with GHES instances. In a session running on your own machine, the `gh` CLI takes its place. Authenticate it against your host, and Claude can then run `gh` commands there:

```bash
gh auth login --hostname github.example.com
```

Last is a button on claude.ai. In the dialog for adding a marketplace from user settings, the Browse tab offers "Connect to GitHub". It signs you in to github.com, and that sign-in does not open GHES repositories. The dialog has no pointer to the GitHub Enterprise connect flow, which is reached from the repository picker on claude.ai/code.